**Summarizing a changelog with entry-level citations in Python**

A release tool needs a summary from Claude in which claims point back to individual changelog entries. Each entry becomes one text block in a custom content document, a document type that the Claude API does not split further. The document comes first in the user message and the instruction follows as a text block. The Anthropic Python SDK sends both through `client.messages.create`.

```python
client = anthropic.Anthropic()

changelog = {
    "type": "document",
    "source": {
        "type": "content",
        "content": [
            {"type": "text", "text": "Added a dark theme."},
            {"type": "text", "text": "Fixed slow exports."},
        ],
    },
    "title": "Changelog",
    "citations": {"enabled": True},
}

response = client.messages.create(
    model="claude-opus-5-6",
    max_tokens=1024,
    messages=[
        {
            "role": "user",
            "content": [
                changelog,
                {"type": "text", "text": "Summarize this document."},
            ],
        }
    ],
)
print(response)
```